**Branching on MCP Inspector CLI exit codes**

The exit code of `mcp-inspector --cli`, the Model Context Protocol (MCP) Inspector's command-line client, identifies a failure class that a shell `case` statement can switch on. The script below redirects stderr to `err.json`, prints the output on success, handles `3` (authentication needed) and `4` (server unreachable) with messages, and shows the captured error object with `jq` for any other code. `$URL` holds the HTTP server address.

```bash
if out=$(mcp-inspector --cli "$URL" --transport http --method tools/list 2>err.json); then
  echo "$out"
else
  case $? in
    3) echo "needs auth: run the web inspector once to sign in" ;;
    4) echo "server unreachable" ;;
    *) jq .error < err.json ;;
  esac
fi
```